"Course quiz" is the only quiz in the Claude Academy course "Tool use with the Messages API", labeled "Quiz 1 of 1" and listed at 10 minutes. It opens the final group, "Quiz and next steps". After the quiz come the lesson "Start fixing your own tools" and then a completion badge.